The tool-use limit in self-hosted Claude Managed Agents allows a session's primary thread 500 consecutive replies that call tools with no answer from a worker (the process that runs tools such as `bash`) or a client between them. You can't change the number. An agent that calls only MCP tools can reach it, and the turn then ends with `tool_use_limit_reached_error`. Send a `user.message` to continue. If your client sends that message on its own, set a session budget, because otherwise the session's spending is unlimited.